Anthropic's Code Modernization Playbook says an agentic coding solution must integrate seamlessly with a team's existing development workflows and toolchains. It lists four kinds of tooling that should work naturally with AI assistance: version control systems, testing frameworks, build tools and deployment pipelines. The playbook's standard is that this should require no changes to established processes.